Claude Marketplace's additions of November 4, 2026 came from partners that Anthropic grouped into four categories. Chainguard, Checkmarx, Cyera, Rubrik and Tanium supplied products and agents for securing code and systems. Datadog and Netlify supplied development infrastructure for engineering teams. The tools for marketing and creative work came from AirOps, Runway and Webflow, and the productivity apps came from Asana, Glean, monday and Zoom.